Every month, the volunteer behind a community theater's rehearsal-scheduling bot installs the small updates to his Claude library. He has heard that a newer revision of Claude's interface exists and expects one of these updates to switch the bot over eventually.

Minor and patch updates won't make that switch. Each request to the Claude API uses an API version, and the Anthropic Python SDK (the `anthropic` package) ties that version to its own major version, the first number in the package version. Requests use whichever API version was current when that major version was released. Moving to a new API version therefore means upgrading to a new major version of the SDK.

For API version `2026-10-21`, the first SDK release to use it is 2.0.0. The guide "Migrating to API version 2026-10-21" explains how to upgrade, and `print(anthropic.__version__)` confirms which release the bot runs afterward.